Twenty-four hours from awareness is the window a study site has to record an adverse event, both in the participant's medical record and in the electronic Case Report Form (eCRF), and this applies to all adverse events. On the participant's side, any new symptom or change in health is to be reported at once, using a round-the-clock (24/7) number printed on a wallet card. Both duties appear in subsection 8.3.5 of the preliminary protocols drafted by the clinical-trial-protocol skill in Anthropic's anthropics/healthcare repository.